# Glossary: Hidden Waits in a Claude API Request

Some delays on the Claude API come from things that the end user never sees. These entries define four of them.

**Thinking tokens.** Tokens that the model generates while reasoning. Generation is sequential, one token after another, so thinking lengthens the time to finish in the same way as visible text. Any token that goes unwritten, of either kind, shortens the wait.

**Schema compilation.** Structured outputs enforce a response format from a schema, and a new or changed schema incurs a one-time wait while it compiles. Code that produces a fresh schema for every request meets this wait again and again.

**Compiled-schema expiry.** A compiled schema stays cached only for a while after its last use. The defence against repeated compile waits is stability: fixed schemas and a fixed tool set.

**Cold fallback.** Fast mode, selected with the request's `speed` field, buys faster output with dollars. When a fast request is rejected with a 429 rate-limit error, an application may retry it at standard speed. Whether that retry can reuse the cached prompt prefix depends on whether fast and standard speed share cached prefixes. If they don't, the fallback also starts from a cold prompt cache, and uncached input tokens add to the time to first token. The Fast Mode documentation states how the mode is rate-limited and whether prefixes are shared, and an application should plan its 429 handling from those two answers.